Kwame's parcel-tracking agent calls a courier lookup tool and sends the result back to Claude. His helper function rebuilds Claude's previous message from only the tool call, since the rest looked like clutter. Every request succeeds, yet the responses after a lookup contain no reasoning at all.

The agent uses extended thinking on the Claude API, which sets a fixed reasoning budget with `budget_tokens` and returns the reasoning in a thinking block. During a tool loop, the assistant turn must go back whole, with that thinking block first. Once code drops the block, the turn in progress no longer starts with one, and the API serves the request with thinking off. No error marks the change, and the only sign is a response without a thinking block. Kwame's fix is to return the assistant turn exactly as received, thinking block at the front, and stop rebuilding it from parts.